# Quiz: Which Claude Memory Command Produced This Result?

Claude's memory tool (`memory_20250818` on the Claude API) has six commands: `view`, `create`, `str_replace`, `insert`, `delete` and `rename`. Your application runs each one and replies with text in a `tool_result` block. The strings below follow the recommended wording, which an application may change if it needs to. Name the command behind each line.

1. `File created successfully at: /memories/trip.txt`
2. `The file /memories/trip.txt has been edited.`
3. `The memory file has been edited.` with numbered lines underneath
4. `Successfully renamed /memories/trip.txt to /memories/lisbon.txt`
5. `Successfully deleted /memories/lisbon.txt`
6. `The path /memories/rome.txt does not exist. Please provide a valid path.`
7. `Error: The path /memories/rome.txt does not exist. Please provide a valid path.`
8. `Error: The path /memories/rome.txt does not exist`
9. ``No replacement was performed, old_str `hotel` did not appear verbatim in /memories/trip.txt.``

## Answers

Lines 1 to 5 are successes, from `create`, `insert`, `str_replace`, `rename` and `delete` in that order. The two "edited" messages are easy to confuse: `insert` names the file, while `str_replace` says "The memory file" and appends a line-numbered snippet of the result.

Line 6 comes from `view`, whose missing-path message has no "Error:" prefix. Line 7 adds the prefix and belongs to `str_replace`. Line 8 has three possible origins: `insert` and `delete` fill in `{path}`, and `rename` fills in `{old_path}`.

Line 9 is `str_replace` finding no verbatim match. Its counterpart covers text that occurs several times, where the file stays unchanged and the handler lists the lines: ``"No replacement was performed. Multiple occurrences of old_str `{old_str}` in lines: {line_numbers}. Please ensure it is unique"``.